Before Claude can report the weather through a tool in a streamed Messages API response, the request has to describe that tool: what it is called, what it does, and which argument it needs. For a lookup that requires a city and state as one string, the description is this object:

```json
{"name": "get_weather", "description": "Get the current weather in a given location", "input_schema": {"type": "object", "properties": {"location": {"type": "string", "description": "The city and state, e.g. San Francisco, CA"}}, "required": ["location"]}}
```

Given this definition, `claude-opus-5` produced the input `{"location": "San Francisco, CA"}` in an example stream. The object goes into the request's `tools` list.